**Contributor rules: touching conversation state in our Claude API client**

Our client calls Claude Sonnet 5.5 (`claude-sonnet-5-5`), a model with preserved thinking, and returns thinking blocks on every turn. Each of those requests gets a prefix check, which fails when content ahead of a thinking block has changed. These rules keep the client append-only.

**Rule 1: assistant turns are read-only.** Store what the API returned and resend exactly that. Do not filter out thinking blocks with empty text, since dropping them is a known cause of failed checks.

**Rule 2: `system` and `tools` are built once.** Construct them when a conversation starts and send that same copy on every later request of the conversation.

**Rule 3: updates go last and stay put.** Anything new becomes a new message at the end, and later requests leave it where it was placed.

How the rules apply to common feature requests:

| Feature request | Rejected approach | Accepted approach |
| --- | --- | --- |
| Give Claude extra instructions of ours partway through | Regenerate `system` | Append a system message, a `role: "system"` entry in `messages` |
| Tell Claude the current date or mode | Insert the value into `system` each time | State the value in the newest turn |
| Offer a new tool, retire one or reword one | Edit `tools` | Keep `tools` fixed and add or remove tools in a system message |
| Pick up tools from an MCP server that just connected | Merge them into `tools` | Add them in a system message |

Two cases need a separate design discussion. Text that other people can edit is an exception to the system-message approach and is handled differently. Rebuilding a saved conversation can also fail the check and has a fix of its own.